When a deployment does not offer Claude Tag reporting, the daily summaries from `GET /v1/organizations/analytics/summaries` (Get Activity Summaries in the Claude API, for Claude Enterprise organizations with a `read:analytics` key) contain no Claude Tag keys at all. Code that parses the response should handle absent keys as well as null values. The keys that can be missing this way are `claude_tag_daily_active_user_count`, `claude_tag_weekly_active_user_count` and `claude_tag_monthly_active_user_count`, which otherwise count active Slack users.